A developer at a tutoring company runs a bot that sits in long study sessions, and he wants to control how long a session can stay idle before it times out. For some rooms he wants no timeout at all. The video-sdk/linux skill in the partner-built Zoom plugin (anthropics/knowledge-work-plugins) covers this for the Zoom Video SDK for Linux. The setting lives on `ZoomVideoSDKSessionContext`, the structure filled in before joining, in a field called `sessionIdleTimeoutMins`. Its value is a number of minutes. The skill's example sets it to 40, and its comment notes that 0 means the session never times out.

```cpp
session_context.sessionIdleTimeoutMins = 40; // 0 = never timeout
```

For the open-ended rooms he would assign 0 instead of 40. He sets the field before calling `video_sdk_obj->joinSession(session_context)`, because the context is what that call receives.